If every workload identity federation rule tied to one issuer is rejecting token exchange in the Claude API, one cause to check is whether that federation issuer has been archived. Archiving the registered OIDC provider makes all rules referencing it refuse the exchange. The state is visible on the beta `BetaFederationIssuer` object, where a timestamp instead of null appears in the `archived_at` field.